A data analyst clicks the button that sets up all the agents, and it stops with an error while uploading their instruction manual. In Anthropic's Research Desk workshop for Claude Managed Agents, that manual is a Skill, `skills/edgartools/SKILL.md`, which tells analyst agents how to pull SEC data and is uploaded through the Skills API.

When provisioning fails at the skill step, the workshop's troubleshooting table points to two checks. The upload folder name must match the `name` in the SKILL.md frontmatter, which is `edgartools-sec-data`. The frontmatter also needs a lowercase hyphenated `name` and a non-empty `description`.

The local directory is called `edgartools`, but the upload uses the skill's name, as in this line of the workshop's curl command for publishing a version:

```bash
-F "files[]=@skills/edgartools/SKILL.md;filename=edgartools-sec-data/SKILL.md"
```